**`mount_path` for memory stores in a self-hosted sandbox**

`mount_path` is the location inside a self-hosted sandbox where an attached memory store is placed. Claude Managed Agents sessions running in such a sandbox gained the ability to attach memory stores on August 19, 2026. The workers in the Python, TypeScript, and Go SDKs do the transfer in both directions: they download every attached store to its `mount_path`, then sync what the agent changes back to the store.